A kitchen helper converts cups to grams for cooks with flour on their hands. Its system prompt includes "answer directly without deliberating," which Claude Fable 5.1 usually followed. After the move to Claude Fable 5.2, replies begin with thinking again, although the line is unchanged.

On Claude Fable 5.2, a line like this doesn't stop the model from thinking at `medium` effort and above. The control that fits is the effort level, which sets how much the model thinks, how many tool calls it makes, how long a turn takes, and how many tokens it uses. The default for Claude Fable 5.2 on the Claude API is `high`.

The developer should delete the line from the system prompt and lower the effort level, testing against the app's own evals. The prompt change belongs in new conversations only, because a resumed conversation can fail with a 400 error.